Managing AWS resources from an AI assistant is possible through a server that works with AWS CLI (command-line interface) commands. Someone who wants Claude to handle resources this way can find the server among the plugins of the Claude marketplace on claude.com and add it to Claude from there. It is listed under the name AWS API MCP Server.